A removed person can reappear in a Claude Enterprise organization if their identity provider account was left active, since automatic provisioning can add them again the next time they sign in. Signing them out doesn't block access either, as they can sign straight back in. Keeping someone out means removing the member or, where single sign-on is required, disabling their account in the identity provider. That second step blocks new sign-ins, though the person remains listed as a member.